**Q: Why odd-sized sensitivity grids in Anthropic's dcf-model skill?**

An odd number of rows and columns guarantees a true center cell, and the `dcf-model` skill in Anthropic's financial-services repository reserves that cell for the base case. The standard size is 5×5, sometimes 7×7. The middle row header and middle column header must exactly equal the model's actual assumptions: with a base WACC (weighted average cost of capital) of 9.0% and terminal growth of 3.0%, the middle row reads 9.0% and the middle column reads 3.0%. The center cell's output must then match the model's implied share price, which is the sanity check that the table is built correctly. The skill also calls for highlighting that cell with a medium-blue fill (`#BDD7EE`) and bold font.